**Briefing: a Code with Claude session on how Claude Code engineers work**

Anthropic's Code with Claude site, hosted on claude.com, has a page for a session about working with Claude Code. The page's address is `https://claude.com/code-with-claude/session/sf-rearchitecting-your-workflows-with-claude-code`, and the final part of that address names the theme as rearchitecting workflows with Claude Code.

Anthropic describes the session in two sentences. The first is the pitch: "Stop babysitting your AI and start orchestrating it." The second states the content: "A walkthrough of the workflows Claude Code engineers use to get the most out of the agent."

Three points follow from that description. The format is a walkthrough. The subject is workflows, specifically those that Claude Code engineers use themselves. The purpose Anthropic gives for those workflows is getting the most out of the agent, which is the description's word for Claude Code.

The pitch sets up the contrast that frames the session. Babysitting is the habit it tells the audience to stop, and orchestrating is the practice it tells them to start.